**So I was reading through a discussion on the Anthropic Rust SDK repo and saw one person insulting another. It wasn't aimed at me. Can I still flag it, and where would I send it?**

You can. The Code of Conduct of the Anthropic SDK for Rust (GitHub repository anthropics/anthropic-sdk-rust) addresses its reporting instructions to anyone who experiences or witnesses unacceptable behavior, so a bystander's report is covered. Insulting comments are on its list of unacceptable behavior, and discussions are among the project spaces it applies to. The contact address is opensource@anthropic.com. On how reports are handled, the document states: "All reports will be reviewed promptly and confidentially."